An application that declares a code execution tool version older than `code_execution_20260120` does not meet the requirement for having Claude call its tools from code. On the Claude API, that pattern of Claude's scripts invoking developer tools inside a sandboxed container is programmatic tool calling, and it is available only with the code execution tool at `code_execution_20260120` or a later version.